**Where to change IP rules, size caps, waits, and sign-in limits**

An administrator of a Claude apps gateway may need to restrict client addresses, accept larger requests, change how long the gateway waits for an upstream to respond, or loosen per-IP sign-in throttling. Each need has its own optional block at the top level of `gateway.yaml`. Client address rules go in `access_control`, size caps in `limits`, the time-to-first-byte wait in `timeouts`, and sign-in throttling in `rate_limits`. Most deployments can leave these four HTTP tuning blocks out and run on the defaults.